**New to the Claude API here. I inherited code that passes `budget_tokens`, and a comment calls it "extended thinking." What is that, and is it still current?**

Extended thinking is a setting for earlier Claude models that gives thinking a fixed token budget, and it is deprecated. A request turns it on by setting `thinking.type` to `"enabled"` and putting the budget in `budget_tokens`. In the Python SDK, the argument to `client.messages.create` looks like this:

```python
thinking={"type": "enabled", "budget_tokens": 10000}
```

Check which model your code calls. Claude Opus 4.6 and Claude Sonnet 4.6 accept the setting, but you should migrate to adaptive thinking, where `output_config.effort` controls depth. Claude 4.7 and later models return a 400 error. Claude Opus 4.5 and Claude Haiku 4.5 have only extended thinking.